**New server, same key, and now the Claude Messages API gives 403 `permission_error`. Why?**

Read the error message. If it says the following, your organization's IP allowlist rejected the call:

```
Your IP address isn't in this organization's allowed range.
```

IP allowlisting is a beta feature that accepts covered requests only from IP ranges that an organization admin or owner has listed. With it turned on, an API request to any covered endpoint is rejected when it comes from an address off the list, and the Messages API reports that as a 403 `permission_error` with the message above. Ask an admin or owner to add the new server's public IP address.